Whether Claude Desktop is already present on a Windows machine decides how the offline package gets there. Machines with no copy of the app simply have the package provisioned for all users. Machines that run the standard package need the separate procedure that replaces the standard package with the offline one. Sort your Windows fleet into these two groups when you distribute the offline installer for Claude Desktop on third-party (3P).